**Q: We came in through AWS Marketplace. Is there an event marking when our org's setup was finished?**

Yes, look for `managed_organization_setup_completed` in the Claude Compliance API activity feed. This activity, returned as a `ManagedOrganizationSetupCompleted` object, records that setup of a managed (AWS Marketplace) organization was completed. It has no fields specific to the event. You get the `actor`, plus the optional `id`, `created_at`, `organization_id` and `organization_uuid`, so `created_at` is where the timing appears when it's present. Don't confuse it with `marketplace_created`, which records an admin creating an organization marketplace. To query for it:

```
GET /v1/compliance/activities?activity_types[]=managed_organization_setup_completed
```